Cutting Anthropic's access to a formerly used Amazon S3 bucket calls for a conversation with your Anthropic account team first whenever its storage destination, shown as **Draining**, can't be deleted. This applies to customer-owned storage in the Enterprise Frontier Safeguards (EFS) beta. On one platform, deletion is unavailable after any workspace has used the destination, so the status persists and you should expect to retain both bucket and access. That platform is Claude Platform on AWS.